# Design note: sign-in and Conditional Access in the Microsoft 365 connector

The Microsoft 365 connector for Claude Desktop, available in Claude for Government, leaves access control with the agency's Microsoft tenant.

**Token path.** Each member authenticates with their own Microsoft account on their own machine, where the connector runs. Claude Desktop talks to Microsoft Graph straight from the device, so neither the Graph calls nor the sign-in tokens pass through any Anthropic service. Content that Claude then reads into a conversation is treated the same as other material the member sends to Claude.

**Reach.** Permissions are delegated, which caps the application at what the signed-in member can already do. Existing Microsoft 365 permissions, sharing rules, and Conditional Access policies keep applying without change.

**Two sign-in routes.** Browser sign-in uses the loopback redirect `http://localhost`: Microsoft Entra sends its response to a temporary listener on the member's machine, and the response never leaves the device. Brokered sign-in uses the operating system's account broker on Windows and macOS devices that meet the brokered sign-in requirements. It relies on the two other redirect URIs, `ms-appx-web://Microsoft.AAD.BrokerPlugin/APPLICATION_CLIENT_ID` (with the Application (client) ID filled in) and `msauth.com.anthropic.claudefordesktop://auth`. The brokered route carries the device-identity claim that policies like **Require compliant device** evaluate, which is why all three URIs should be registered even by administrators unsure that they need them.

**A side effect to manage.** The Entra app needs **Allow public client flows** set to **Yes**, which also opens the device-code sign-in flow to phishing abuse. A Conditional Access policy targeting **All resources** can block that flow, but one targeting this app registration cannot. Conditional Access evaluates the resource for which a token is requested rather than the requesting client. Blocking is optional as far as the connector is concerned, since it works either way.